**Agent Skill: the basic structure**

An Agent Skill is a folder that contains a `SKILL.md` file. That single file can be the whole skill. The `roll-dice` example, which gives an agent the ability to roll dice using a random number generator, consists of one `SKILL.md` file of under 20 lines inside a folder named `roll-dice`. In VS Code with GitHub Copilot, the example sits at this path in the project:

```
.agents/skills/roll-dice/SKILL.md
```